**What a person grants when connecting Outlook.com or Hotmail to Claude**

Mail, mailbox settings, calendars, files, and people are the areas covered when a personal Microsoft account is linked through Claude's Microsoft 365 connector on a Free, Pro, Max, or Ultra plan. In Microsoft Graph terms, mail is `Mail.Read`, `Mail.ReadWrite`, and `Mail.Send`. Mailbox settings are `MailboxSettings.Read` and `MailboxSettings.ReadWrite`. Calendars use `Calendars.Read` and `Calendars.ReadWrite`, files use `Files.Read.All` and `Files.ReadWrite.All`, and people use `People.Read`. The request also includes `User.Read` and `offline_access`.